**`slack_channel_id` is optional on `GET /slack_channels`**

The `slack_channel_id` query parameter narrows the Claude Tag API's `GET /slack_channels` request to a single Slack channel. Omit it and send only `slack_workspace_id`, and the request lists every channel that's set up in that workspace. The Claude Tag API, which lets your own systems set up Slack channels for Claude, is in beta and available on a Claude Enterprise plan.

```bash
curl \
  "https://api.anthropic.com/v1/organizations/claude_tag/slack_channels?slack_workspace_id=T01ABCD2EFG" \
  -H "x-api-key: $ANTHROPIC_API_KEY" \
  -H "anthropic-version: 2026-10-21" \
  -H "anthropic-beta: experimental-claude-tag-2026-10-21"
```